About 9,000 employees a month and more than 200 custom skills: those are the adoption figures in Anthropic's case study of World Wide Technology. The monthly count had risen from only a couple hundred users in the first month, and no other AI tool at WWT had as many. The tool in question was Claude, and the custom skills were built by the WWT employees who used it.